**Q: Once Claude finishes customizing a plugin, what kind of report do I get?**

The cowork-plugin-customizer skill in Anthropic's knowledge-work-plugins repository tells Claude to summarize what it learned, grouped by where each finding came from. Its example looks like this:

```markdown
## From searching Slack

- You use Asana for project management
- Sprint cycles are 2 weeks

## From searching documents

- Story points use T-shirt sizes

## From your answers

- Ticket statuses are: Backlog, In Progress, In Review, Done
```

The summary must always cover MCP connectors as well: which ones were connected during setup and which ones you should still connect, with instructions on how to connect them.